An IT administrator hears from a peer at another company that their cloud provider offered them Claude Fable 5 without stored prompts. Her own inbox holds no such offer, and she wants to know how to put her organization's name forward.

What the peer received is the limited-time option to use zero data retention (ZDR) with Claude Fable 5.2, Fable 5.1, and Fable 5. It is for eligible customers' own internal business applications and serves as a transition to Enterprise Frontier Safeguards (EFS), Anthropic's offering that pairs automated safety monitoring with optional customer-controlled storage of retained monitoring data.

There are two routes. Anthropic or the customer's cloud provider contacts eligible organizations directly. An organization can also ask to be considered by submitting the form at https://claude.com/form/enterprise-frontier-safeguards. The administrator can use the form now, keeping in mind that it is a request for consideration and that the option goes to eligible customers.